At the start of a Claude Code session, the beginning of MEMORY.md is loaded up to a cap of 200 lines or 25KB, and the limit reached first is the one that applies. What gets loaded are learnings, such as preferences, that Claude saved on its own during the user's work. The feature behind this is auto memory, and it has to be on for the load to happen.